**Setting "Requests inspected (%)" to 0 with "Block the request" selected would lock everyone out, wouldn't it?**

It would do the opposite. In Claude Enterprise's Inference hooks, 0 turns inspection off and 100 inspects everything. **Block the request** is a failure policy: it stops inference when your AI security server can't deliver a verdict. It doesn't touch traffic that was never sampled, so requests and files outside the chosen percentage proceed without inspection under that mode too.

For values in between, each request is sampled once for its whole conversation turn. The decision isn't made per conversation, which means that one chat can have some turns inspected and others skipped. The setting is under **Rollout** on the Inference hooks settings page.